What access does Claude have when it acts on a Qonto business account? According to the plugin's listing in the Claude marketplace, it has the same access that the user already has in the Qonto app, and this holds for every action. The listing makes this claim about Qonto MCP, the connection provided by the Qonto plugin.